**Q: I'm building a RAG system over our company's slide decks. Can I just drop the PDFs into my embeddings as they are?**

That can go wrong. The Claude Cookbook warns that when slide content is part of RAG (retrieving content through embeddings so a model can answer from it), introducing multimodal PDFs into the embeddings can cause problems. Multimodal here means that the file mixes text with visual elements such as charts and graphs.

The Cookbook's workaround is to use Claude's vision capabilities to convert the deck into a text representation first. You give Claude the PDF through the Claude API, ask it to narrate every slide in detail, and then work with that narration, which suits text-only workflows such as vector search.